# Impact assessment: turning off the Compliance API while jobs read plugins

**Purpose.** A Claude Enterprise administrator plans to switch the Compliance API off. This assessment shows how jobs that call the Plugins API, which inventories and manages plugins, would be affected.

**Why the two are connected.** `read:compliance_org_data` is the Compliance API's scope for effective settings and for organization metadata, namely names, types, roles and groups. With the Compliance API on, a Compliance Access Key holding it can read plugins and needs no second key. It never allows writes or marketplace validation. The other two scopes that open the `GET` endpoints and archive downloads are `read:plugins` and `read:org_audit`.

| Job's key | Result of a `GET` after the switch |
| --- | --- |
| Own organization, `read:compliance_org_data` only | `400` |
| Own organization, that scope plus `read:plugins` or `read:org_audit` | Reads continue through the other scope |
| No organization of its own | `404` on every request |

**Choosing a replacement for the first row.** Either remaining read scope restores plugin reads. If the job should also validate marketplaces, meaning check their content before they are connected, choose `read:plugins`, which is the only one of the three read scopes with that ability.

**What the switch does not close.** All three read scopes can download files from plugins in members' personal marketplaces, even files that the admin settings in claude.ai keep out of view. Moving a job to `read:plugins` or `read:org_audit` preserves that access. These downloads can be recorded in the Compliance API Activity Feed, but no record is guaranteed, so reviewers should decide who holds each key without depending on the feed.